MongoDB (Self-Managed MCP) is a plugin listed in the Claude marketplace at claude.com/marketplace/plugins/mongodb-self-managed-mcp. According to its listing, it connects to any MongoDB deployment. The connection runs through a self-managed MongoDB MCP Server and uses the user's own connection string. The listing page carries an "Add to Claude" link.